**Auto mode and recursive deletes in Claude Code 2.1.352**

Auto mode in Claude Code was changed in version 2.1.352 to block a recursive delete that its safety check flags, even if an ask rule covers that command. The change applies where the user is able to allow a blocked command. The ask rule still takes effect afterwards: its prompt opens once the user allows a retry.